An unfamiliar sign-in that comes back after being removed should be reported to the organization's administrator, since the administrator can look into it through the agency's identity system. The same goes for anything else odd in a Claude for Government user's list of active sign-ins. The immediate response to a sign-in the user doesn't recognize is to end it on the web portal's **Sessions** tab, where **Sign out *N* other sessions** removes all but the current one.